**Q: Does one Anthropic organization span all of our Google Cloud projects? I created a second project and expected Claude Models on Google Cloud (Anthropic managed) to work there right away.**

It doesn't span them. Every Google Cloud project has its own Anthropic organization, so the second project needs its own setup. Begin at step 2, which comes after the Marketplace subscription step and enables two services:

```bash
gcloud services enable claude.googleapis.com \
  anthropic-managed-claude.cloudpartnerservices.goog \
  --project=my-project-id
```

Replace `my-project-id` with the new project's ID. The first service serves the API, and calls fail without it. The second attributes the project's usage to your subscription. Then continue through the remaining steps, beginning with clicking **Activate** on the Claude page in the Google Cloud console to set up that project's Anthropic organization.